An authorization server may receive the origin of a connector's tunnel URL from Claude when it expected an internal hostname. That substitution happens when the MCP server is behind an MCP tunnel and its Protected Resource Metadata lists an internal hostname. The intended setup for Enterprise Managed Auth, which signs in users on Claude Team and Enterprise plans with no consent screen, is to publish the tunnel URL of the connector as the `resource` value, the field that names the MCP server the token is meant for.